**Q: Reviewing a pull request that puts `multiagent={...}` inside `client.beta.sessions.create` for Claude Managed Agents. That looks off to me. Is it?**

It's on the wrong call. The `multiagent` block, which defines who a coordinator can delegate to, is part of the agent definition passed to `client.beta.agents.create`. The session call refers to the finished agent by ID. In Python, with `agent` and the environment `env` already created:

```python
session = client.beta.sessions.create(
    agent=agent.id,
    environment_id=env.id,
    async_tools={"type": "enabled"},
    budget={"type": "limit", "max_list_cost": {"amount": "2500", "currency": "USD"}},
)
```

The budget amount is in cents, so this caps the session at $25.00, workflow runs included. Your client creates this one session and reads one stream, while the coordinator decides when to delegate. Both calls are beta, and the SDK sets the `managed-agents-2026-04-01` header automatically.